Testing doesn't have to stop when you submit a Linked billing app in the Claude Platform OAuth beta. Connections made by test users (the named people allowed to link before launch) survive, and the **Test users** list remains editable, even if the outcome is **Not approved**. Look for the outcome on the app's Claude Console page; the person who published the app usually gets it by email from Anthropic too. From submission until that outcome arrives, the status reads **In review**.